**`oauth-authorization-server` and `openid-configuration`**

`/.well-known/oauth-authorization-server` (RFC 8414) is the first place Claude looks for an MCP connector's authorization server metadata. `/.well-known/openid-configuration` (OpenID Connect Discovery 1.0) is the fallback that Claude tries next. Only one of them has to answer, so a `404` on one is expected as long as the other returns `200`. Most hosted identity providers serve only `/.well-known/openid-configuration`, and this group includes Auth0, Okta, Microsoft Entra, Keycloak and Supabase Auth.